**Checking whether a Linux host suits a Zoom Meeting SDK build**

Three checks tell a developer whether a Linux machine matches the stated requirements. First, the distribution should be Oracle Linux 8, CentOS 8 or 9, or Ubuntu 22 or later. Second, the processor architecture should be x86_64. Third, the toolchain should include gcc/g++ able to compile C++11 and cmake at version 3.16 or newer. These criteria come from the Linux reference for the Zoom Meeting SDK in the partner-built Zoom plugin, found in anthropics/knowledge-work-plugins.